**Q: I build MCP servers through the SDK, and every tool shows up as `mcp__myserver__lookup` when I only named it `lookup`. Can I get my own names back?**

Yes. Claude Code adds an `mcp__<server>__` prefix to tool names from SDK-created MCP (Model Context Protocol) servers, and the environment variable `CLAUDE_AGENT_SDK_MCP_NO_PREFIX` skips it. Set the variable to `1` and the tools use their original names, so `mcp__myserver__lookup` is called `lookup`.

```bash
export CLAUDE_AGENT_SDK_MCP_NO_PREFIX=1
```

The variable is for SDK usage only, and it covers tools from MCP servers that were created through the SDK.